**The command finished silently. Did anything happen?**

Dele, a freelance web developer, ran `claude --init-only` to install a client project's dependencies through his Claude Code hooks, the handlers that run automatically at lifecycle events. The shell prompt came back with no text at all, and he suspected that his configuration had been ignored.

Silence is the normal result: when `--init-only` succeeds, Claude Code prints nothing to the terminal. The way to verify the run is a debug log. Launch with `claude --debug-file <path> --init-only`, replacing `<path>` with a location for the log file:

```bash
claude --debug-file /tmp/claude-init.log --init-only
```

Dele then opens that file and looks for entries for the `Setup` and `SessionStart` hooks. Both are worth checking, since `--init-only` runs `Setup` hooks along with `SessionStart` hooks that use the `startup` matcher.